**Decision guide: which redirect URI to register for terminal login to self-hosted Claude Managed Agents**

Developers log in to a self-hosted Claude Managed Agents server from a terminal with `cma-server-admin login`, which signs them in through your OpenID Connect identity provider. The login depends on an application registered in that provider. Whichever provider you use, the application is native ("public"), carries no client secret, and uses the authorization code grant with PKCE. The redirect URI is the part that varies, and two of the choices call for a `-listen` flag on the command.

**Does your provider need nothing special?** Register `http://127.0.0.1/callback`. Developers run the command from the top of the extracted archive in its plain form:

```bash
./cma-server-admin login https://cma.example.com
```

**Is your provider Microsoft Entra ID?** Register `http://localhost/callback`, and have developers add this flag to the `login` command:

```bash
-listen localhost:0
```

**Does your provider insist on a port in the redirect URI?** Pick a fixed port and put it in the registered URI, for example `http://127.0.0.1:8123/callback`. The developers' flag then names that address and port:

```bash
-listen 127.0.0.1:8123
```

The administrator chooses the URI and the developers type the flag, so tell them which flag applies. Adding `-h` to `login` prints the remaining flags.

Don't confuse the redirect URI with the server's URL, which is the address passed to `login`. That address follows its own rule: it uses `https://`, unless it points to `localhost`, `127.0.0.1`, or `::1`, where `http://` is permitted. Once started, the command brings up the provider's sign-in page in a browser and then saves the `cma-server` profile for the `ant` CLI.